AADCs are among the children's online safety laws tracked by the claude-for-legal product-legal currency watch, a plugin file listing fast-moving legal areas. As of its May 2026 verification, the file recorded the UK AADC as in force and the California AADC (AB 2273) as enjoined, with a note to verify the current status of *NetChoice v. Bonta*. Multiple other state AADC-style laws were pending or in force. The file also said to check the status of KOSA and other federal children's online safety bills, which change frequently.